Two messages from Anthropic arrive for a manufacturing firm's maintenance assistant. One asks the team to respond to an investigation, and the other asks a question about its usage. The developer plans one handler that drops a reply file in storage for both.

They need different routes. In Enterprise Frontier Safeguards (beta), these messages are Safety Notices, and `kind.type` tells them apart.

When `kind.type` is `response_requested`, write the response file for the Safety Case (the investigation request) named in `case_ids`. It goes to `review-responses/<case_id>.json`, or `<organization ID>/review-responses/<case_id>.json` in Google Cloud Storage, and it uses the Safety Case's `rvc_` ID.

When `kind.type` is `question`, contact your Anthropic account team with the answer. The handler can therefore send the first kind to the reviewers who write response files and the second to whoever talks with the account team.